**asset-comps: briefing research subagents**

The asset-comps skill in Anthropic's anthropics/life-sciences repository tells Claude what to give each research subagent: the content of `references/00-research-standards.md`, the actual list of competitors (not placeholders), the subject asset profile and the sources to use. One subagent is assigned the subject asset itself. Subagents write markdown findings to `<workdir>/waypoints/`, with names such as:

```
research-level1-[target].md
```

Each file ends with an `## Anomalies` section holding the subagent's `anomaly_flags`, and subagents list any PDFs worth downloading.